**Setting who must approve a pull request**

A team that wants to control whose approval a pull request needs writes that requirement down as rules. Those rules go in `.claude/approvals.yml`, the policy file that Claude Approvals uses to determine the required approvers. Before planning around it, check the organization's plan: the feature is a public beta for organizations on a Team plan or an Enterprise plan.